**Q: What encrypts the files Anthropic drops into our own S3 bucket under EFS?**

The KMS key that you create along with the bucket does. In customer-owned storage for Enterprise Frontier Safeguards (EFS, in beta), a workspace's Sealed Safety Data goes to an Amazon S3 bucket in your AWS account. That bucket's default encryption key is your KMS key, so it encrypts what Anthropic writes there.

Claude Platform also has a customer-managed key that you attach to a workspace. That one is separate from the bucket's key. If you deploy the setup file with CloudFormation or Terraform, it creates the bucket's key together with the bucket and the IAM roles.